Keeping newlines and printable ASCII intact while escaping all other characters is the goal when page-influenced text goes into an approval question. A TypeScript `confirm` callable for the browser toolset (beta, Anthropic's TypeScript SDK) can do so by serializing to indented JSON, matching the unwanted characters with a regular expression, and substituting each one's code in hexadecimal, zero-padded to four digits after `\u`. Anthropic's example calls this helper `shown`:

```typescript
const shown = (value: unknown): string =>
  JSON.stringify(value, null, 2).replace(
    /[^\n\x20-\x7e]/g,
    (match) => `\\u${match.charCodeAt(0).toString(16).padStart(4, "0")}`
  );
```